**"Pull back tables and selected models" (Binder Gauntlet cluster rule 6)**

The sixth rule in Binder Gauntlet's cluster guide (anthropics/life-sciences) has the Claude Code session retrieve tables and selected models instead of whole prediction folders, and keep `designs.csv` and `report.md` current in the working folder. At the end nothing is left running. The session removes this run's utility pod, the small sleeping pod used for `kubectl cp` and `kubectl exec`, by name. The work volume mounted at `/work` stays until the user has copied what they need, and it is removed, by name, only when the user says so.